**Ordinary call: the target state of an async conversion**

An ordinary call has one final result. To bring an async call in the Claude Messages API to that state, begin by ending it if it is running, either by waiting for its final result or by ending the call yourself. Next, replace the call's first result in `messages` with a single final result containing the output Claude should keep, and omit text saying that the call is running. When an error's fix names one call, only that call gets converted.